Reporting on security posture, analyzing findings, and managing apps on the StackHawk platform are all tasks that can be done by querying the platform's API. An agent doing this work has to authenticate, retrieve the data, and present the results. The Claude marketplace lists a plugin for these queries which, by its own description, guides agents through each of those steps. That plugin is called StackHawk API.